**The error hierarchy in `_exceptions.py` of the Anthropic Python SDK**

`_exceptions.py` defines the error hierarchy of Anthropic's Python SDK, as described in the CLAUDE.md contributor guide of anthropics/anthropic-sdk-python. `AnthropicError` is the root class. `APIStatusError` has one subclass per status and takes its `.type` from the response body. Transport failures are covered by `APIConnectionError` and `APITimeoutError`. A further class, `RetryableError`, opts a request into the retry policy when it is raised.